Thirty days is the time that Core Maintainers of the Model Context Protocol (MCP) project have to name a new Lead Maintainer if every Lead Maintainer has left. The appointment itself needs a majority vote of the Core Maintainers. Until someone is appointed, the project runs on a higher threshold, a two-thirds vote of those same Core Maintainers. These rules apply only when no Lead Maintainer remains to pick a successor, and they were laid down in SEP-2085, a proposal dated 2025-12-05 that is kept in Final status as a record of the accepted design.